Holding the Admin role in a Claude organization isn't enough to change which Microsoft Purview labels Claude is blocked from, and neither is a custom role limited to the Privacy permission. The task needs Owner-level access on an Enterprise plan: Owner, Primary Owner, or a custom role with Owner access. These are the Claude-side role requirements for sensitivity label blocking, which is in beta.